Jamal, who builds internal dashboards, types `/compact` in Claude Code several times each afternoon. He considered setting up a text-expansion tool just to save the keystrokes.

Claude Code can run a slash command from a single key through the `command:<name>` action, which runs `/<name>`. It is unbound by default, so Jamal assigns it himself. He runs `/keybindings` to open `~/.claude/keybindings.json` and adds a block for `Chat`, the context for the main chat input area:

```json
{
  "bindings": [
    {
      "context": "Chat",
      "bindings": {
        "meta+g": "command:compact"
      }
    }
  ]
}
```

Pressing `Meta+G` now runs `/compact`. The value is `command:` followed by the command's name, written without the leading slash. Claude Code detects the saved change and applies it without a restart.